**Reading a clean health panel with care**

A furniture retailer's operations developer plans a morning routine: open the Inference hooks settings page, see zero failures, and mark the AI security server as fine. The server returns allow or deny verdicts on employee prompts in the retailer's Claude Enterprise organization.

The endpoint health panel can't carry that weight alone, because it is best-effort. When Anthropic cannot read the counters, the panel shows zero failures and no errors, with no error message of its own. A clean display therefore doesn't prove the server is healthy, and he should confirm against the server directly.

The opposite picture can mislead too. **Failures per minute** counts every failure, including network and DNS errors that never trip the circuit breaker, the mechanism that stops enforcement after sustained server failures. The number can run high while **Circuit breaker tripped** stays empty.